**Comparing models, settings and prompts without a home-made loop**

An engineer at a property management firm wrote nested loops to try two Claude models, several settings and a few prompt wordings against tenant questions. Each new variable means rewriting the script, and her teammates avoid touching it.

Promptfoo suits this job. It is an open source LLM evaluation toolkit that makes it easy to build automated test suites comparing different models, hyperparameter choices and prompts against one another. The Claude Cookbook guide "Retrieval augmented generation" (July 2, 2024) uses it for deeper evaluation of Retrieval Augmented Generation (RAG), the technique of letting Claude answer from a knowledge base.

She can start in the guide's `./evaluation` directory. The models for the end-to-end eval are set in `promptfooconfig_end_to_end.yaml`, and results go to `data/end_to_end_results.json`. Re-running the eval overwrites that file, which ships with a recorded comparison of Claude 3 Haiku and Claude 3.5 Sonnet.